**Sending an access token to a gateway from Claude Desktop on 3P**

A gateway, proxy or server that validates as an OAuth resource server needs an access token whose audience is that server. By default, Claude Desktop on third-party (3P) sends an ID token, whose audience is the app's `clientId`. To switch, put the server's API scope in `scopes` (on Entra ID this determines the audience, as with `api://<server-app-id>/.default`) and change `bearerTokenType` from `id_token` to `access_token`. Both attributes sit in the deprecated, still functional `inferenceGatewayOidc` object.